An IT lead at an environmental nonprofit was filling in a vendor inventory with two columns, one for where data is stored and one for where it is processed. For Claude he was about to write "United States" in both.

Only the first column is that simple. Data from Claude Team and Enterprise plans is stored in the United States. Processing is different: by default it may route through data centers in the US, Europe, Asia and Australia. An organization that wants inference, the step where Claude processes a request and generates its response, kept within the US can restrict it there on an Enterprise plan with usage-based billing. If his organization is on Team, or on Enterprise without that restriction, the accurate entry is US storage with processing that may route through all four regions.